**Surely a server error during a scope upgrade leaves the old link in place, so I can keep billing the customer in the meantime?**

Don't count on it. In Linked billing (Claude Platform, beta), a code exchange for a change of scopes ends the earlier connection between the customer's Claude organization and your user profile, then creates a new one. When that exchange fails with a 5xx response, the earlier connection might be gone already.

Claude API requests that you bill to the customer are refused until a new exchange succeeds. To get there, send the customer to approve again with the new scopes. Should that exchange come back with `invalid_grant`, unlink the customer and have them link again.